To keep a change history, a hospital software team's release manager wants each removal of a service account from a workspace written to a spreadsheet. He asks what the API sends back that he can record.

A successful call to Remove Workspace From Service Account in the Claude API's beta organization API (`DELETE /v1/organizations/service_accounts/{service_account_id}/workspaces/{workspace_id}`, with an `org:admin` OAuth access token, never an Admin API key) returns three fields:

```json
{
  "service_account_id": "service_account_id",
  "type": "service_account_workspace_member_deleted",
  "workspace_id": "workspace_id"
}
```

`service_account_id` is the tagged `svac_...` ID named in the request, and `workspace_id` is the tagged `wrkspc_...` ID named in the request. His spreadsheet should allow for the fact that 200 also comes back when the membership was already removed, and when the target is the implicit default-workspace membership, which persists.